Three readers need an update on the same clinic case this week: the client, the supervising professor and the court. The student handling it is also nervous about missing a filing date during exams.

For the updates, the legal-clinic plugin of Anthropic's Claude for Legal offers `/legal-clinic:status`. It reports case status by audience, and the three audiences are client, professor and court-ready. The student picks the version that fits the reader.

For the dates, the plugin has a separate command:

```
/legal-clinic:deadlines
```

It tracks case deadlines and gives malpractice-aware warnings. Neither command removes the lawyer from the process. Claude for Legal outputs are drafts for attorney review, and the plugins are built with explicit gates before anything is filed, sent or relied on.